**Side by side: two Azure tenants federating with the Claude API on different token versions**

A company runs workloads in two Microsoft Entra tenants and connects both to the Claude API with Workload Identity Federation, where an Entra token is exchanged for an Anthropic access token. Each tenant needs its own federation issuer record and an app registration that represents the Claude API audience.

Tenant A created a new registration with `api.requestedAccessTokenVersion: 2`, so Entra issues it v2.0 tokens. Tenant B reused an older registration in which `requestedAccessTokenVersion` is unset, so it receives v1.0 tokens. Decoding a sample token and reading `ver` shows which case applies.

| Setting | Tenant A (v2.0) | Tenant B (v1.0) |
|---|---|---|
| Issuer URL (`iss`) | `https://login.microsoftonline.com/<TENANT_ID>/v2.0` | `https://sts.windows.net/<TENANT_ID>/` |
| **Token issuer** selector in the Claude Console's **Connect workload** wizard | **v2.0 (login.microsoftonline.com)** | **v1 (sts.windows.net)** |
| Rule `audience` (`aud`) | The audience registration's client ID, `<APP_ID>` | The identifier URI passed as `resource`, for example `api://<APP_ID>` |
| Client ID claim | `azp` | `appid` |

These four rows are the whole difference between versions. The `oid`, `sub` and `tid` claims carry the same values whichever version Entra issues, so matches on them are written the same way in both tenants, each with its own IDs.

Tenant B registers the `sts.windows.net` URL exactly as its `iss` claim spells it. It keeps `"jwks": { "type": "discovery" }`, because for a given tenant the v1.0 and v2.0 URLs share the same JWKS.

Both teams copy `audience` from the decoded `aud` value. The federation rule requires an exact match there, and pinning it causes tokens issued for other applications to be rejected.